# Code review: a support prompt with no guardrails

**Context:** a Python `config.py` for an insurance chatbot on the Claude API, modeled on Anthropic's Acme Insurance example, which uses Claude Opus 5.6.

Submitted code, where `ALL_PRODUCT_INFO` is one long string covering every product and `EXAMPLES` holds sample conversations:

```python
TASK_SPECIFIC_INSTRUCTIONS = " ".join([ALL_PRODUCT_INFO, EXAMPLES])
```

**Comment 1: split the product text.** The Acme example keeps a separate constant per product, `STATIC_CAR_INSURANCE` for cars and `STATIC_ELECTRIC_CAR_INSURANCE` for electric cars, plus `STATIC_GREETINGS_AND_GENERAL` for company details. Individual parts are quicker to adjust when you debug the prompt.

**Comment 2: add the dos and don'ts.** A support prompt should state the important rules for dealing with customers. Brand guardrails and support policies are possible places to draw them from. Acme stores them as a numbered list:

```python
ADDITIONAL_GUARDRAILS = """Please adhere to the following guardrails:
1. Only provide information about insurance types listed in our offerings.
2. If asked about an insurance type we don't offer, politely state
that we don't provide that service.
3. Do not speculate about future product offerings or company plans.
4. Don't make promises or enter into agreements it's not authorized to make.
You only provide information and guidance.
5. Do not mention any competitor's products or services.
"""
```

The first two rules bound the product range. The other three exclude speculation about the future, unauthorized commitments and talk of competitors.

**Comment 3: rebuild the join.** The pieces still end up as one prompt string. To match Acme's order, put the static context at the start, the examples in the middle and the guardrails at the end:

```python
TASK_SPECIFIC_INSTRUCTIONS = " ".join(
    [
        STATIC_GREETINGS_AND_GENERAL,
        STATIC_CAR_INSURANCE,
        STATIC_ELECTRIC_CAR_INSURANCE,
        EXAMPLES,
        ADDITIONAL_GUARDRAILS,
    ]
)
```